The GitHub repository token of a deployment is a write-only argument in the Anthropic Terraform provider (beta). Terraform sends it to the API and never stores it in state or plans. Vault credential secrets get the same treatment. These two stand apart among Managed Agents resources, where state otherwise holds values such as system prompts, custom tool schemas, and memory content in plain text.